# Worked example: collecting an API key with MCP URL mode elicitation

A remote Model Context Protocol (MCP) server, built to the 2026-07-28 specification, calls an external API and needs the user's key for it. URL mode elicitation fits this case: the server sends the user to a web page, so the key never passes through the LLM context, the MCP client or any intermediate MCP server. That lowers the risk of exposure through client-side logging or other attack vectors. URL mode dates from the `2025-11-25` specification and may change. The pattern below is illustrative, not normative.

**1. The server asks**, inside `InputRequiredResult.inputRequests`:

```json
{
  "method": "elicitation/create",
  "params": {
    "mode": "url",
    "url": "https://mcp.example.com/ui/set_api_key",
    "message": "Please provide your API key to continue."
  }
}
```

**2. The user approves.** The client returns the answer in `inputResponses` on the retried request:

```json
{
  "action": "accept"
}
```

A URL mode accept has no `content` field, whereas a form mode accept would carry data matching the requested schema. Here it signals consent only, not that the key has been entered.

**3. The user types the key** directly into a branded form, served over HTTPS on a domain the user trusts.

**4. The server stores the key** securely, bound to the user's identity. For a remote server, that identity MUST come, when possible, from credentials acquired through MCP authorization, such as the `sub` claim.

**5. Later MCP requests** use the stored key to reach the external API.

The server should also plan for other answers in step 2. After `"decline"` it might offer an alternative, and after `"cancel"` it might ask again later.